**Q: My understanding is that the outline builder in the claude-for-legal law-student plugin leaves a hole rather than making up a rule when it has nothing reliable to go on. Is that correct?**

Yes. Where the outline-builder skill in Anthropic's law-student plugin has no reliable source for a topic, it won't invent a rule. It marks the topic this way, and you fill it from your notes:

`[GAP — fill from class notes]`

A second marker covers a smaller hole, where the rule is present but the case illustration is missing:

`[NEEDS CASES — rule stated but no illustrating case]`

The first marker means the rule itself is absent, and the second means only the illustrating case is.